A grant application for a university's urban-economics project needs one line item: the price of turning 1,000 commercial subleases, about 300,000 characters apiece, into summaries. The research programmer wants a high figure and a low figure.

Anthropic has estimated this very workload on the Claude API. The total comes to $556.00 USD on Claude Opus 5.5 and $61.75 USD on Claude Haiku 5.5. The Haiku figure uses that model's long-prompt prices, the higher rates that apply when a prompt is over 100,000 tokens, as each of these is. For Claude Opus 5.6, the recommended starting model, the Opus 5.5 total is a guide: prices match, though token counts can differ.

Both totals should be labeled as estimates in the application. Output length changes from one document to another and from run to run, so the real bill might differ.